The nextflow-development skill's troubleshooting reference, found in Anthropic's bio-research plugin, offers three responses when a container pull fails in an nf-core pipeline. One is to check network connectivity. Another is to try `-profile singularity` instead of Docker. The third, for offline use, is to download the pipeline at a given version:

```bash
nf-core download <pipeline> -r <version>
```